A package mirror, your organization's own source of packages, can supply Python and conda installs in the Claude Science virtual machine on your own computer. This needs Claude desktop app version 19.9903.1 or later. Use version 19.28495 or later if the mirror's name ends in `.lan`, `.internal`, `.local`, or `.home.arpa`, or points to a private network address. HIPAA organizations are an exception: Claude doesn't use the mirror in the virtual machine, and with **Domain allowlist** set to **Package managers only**, packages there come from public sites such as PyPI.